On his first day trying Claude's document generation, Kofi, a junior developer at a logistics firm, runs the setup cell of the Claude Cookbook notebook "Introduction to Claude Skills" (October 2025, Python) and gets `ValueError: ANTHROPIC_API_KEY not found`. He did paste his key into a file, but he saved it beside the notebook. The notebook reads its settings from a `.env` file in the parent directory:

```python
load_dotenv(Path.cwd().parent / ".env")
API_KEY = os.getenv("ANTHROPIC_API_KEY")
```

The fix has three steps. Kofi makes sure that `.env` exists in the parent directory, which he can do with `cp ../.env.example ../.env`. He then checks that the file sets the key in the form `ANTHROPIC_API_KEY=sk-ant-api03-...`. Finally, he restarts the Jupyter kernel, a step that applies whenever `.env` has been created or edited.